**Repair the bucket or swap in a new one?**

Facing a Google Cloud Storage bucket that Anthropic can no longer write to, an engineer on a museum audio-guide app considers pointing the workspaces at a fresh bucket. Under Enterprise Frontier Safeguards (EFS, in beta), that move puts pending Sealed Safety Data at risk. This is the record of prompts, responses, and model reasoning, encrypted in Anthropic's format.

Anthropic retries a failed write. To avoid losing the data, restore the bucket within about 46 hours of the request and leave each workspace on it. Retries end by about 72 hours after the request, and Anthropic then deletes the data. Nobody can recover it, and it never goes to Anthropic-managed storage.

The engineer should fix the original bucket and notify the Anthropic account team immediately. Requests keep working for a grace period of up to 24 hours, after which Anthropic might refuse them.